**`workspace_id` and `workspace_ids` in a returned `FederationRule` (Claude API)**

In a `FederationRule` object returned by the Claude API, `workspace_id` is a legacy single-workspace binding. `workspace_ids` is an array of the tagged IDs of the workspaces the rule is enabled for. The preferred way to manage workspace enablement is `workspace_ids` together with the `/federation_rules/{federation_rule_id}/workspaces` sub-resource. Older rules that carry only the legacy binding may show an empty `workspace_ids`.